A QA engineer's test runner saves a screenshot to disk whenever a checkout test fails. He wants Claude to say what the screen shows, but the file has no web address, and he would rather not set up hosting for throwaway screenshots.

For a local file, the Claude API accepts the image embedded in the request as base64, a text encoding of the file's bytes. In the TypeScript SDK he reads the file with `fs.readFileSync`, converts it with `.toString("base64")`, and builds a `source` with three fields: `type`, `media_type` and `data`.

```typescript
import fs from "fs";

const imageData = fs.readFileSync("image.png").toString("base64");

const response = await client.messages.create({
  model: "claude-opus-5-6",
  max_tokens: 16000,
  messages: [
    {
      role: "user",
      content: [
        {
          type: "image",
          source: { type: "base64", media_type: "image/png", data: imageData },
        },
        { type: "text", text: "What's in this image?" },
      ],
    },
  ],
});
```